**Q: I've clicked through most of the Claude for Government tenant setup wizard and honestly I've lost track of what I did and skipped. Is there somewhere that tells me whether we're ready for the rest of the agency?**

Go to the **Finish** step, the last step of the tenant setup wizard. It shows a live readiness checklist, which reflects the current state of your Claude for Government tenant. One thing to check for yourself: **Connect single sign-on** isn't a required step, but members can't sign in until you connect it. Until the required steps are complete, a **Resume setup** banner appears at the top of the tenant admin pages, and its button opens the wizard.